A holding company rotates the key behind its project-archiving job. The old key deleted Claude projects in any subsidiary, but the freshly created one gets a 403 from the Compliance API everywhere except in one organization.

For projects in the new projects experience, where a key can delete depends on the key:

- A Compliance Access Key (`sk-ant-api01-...`) created in claude.ai after June 2026 deletes them only in the organization it was created in.
- Keys created at admin.claude.com, and most older keys that work across all organizations, can delete them in any organization under the parent organization.

The job can send each delete with a key that covers only the project's organization, or use a key created at admin.claude.com. An organization's compliance settings can still refuse a delete, for example with the error code `organization_requires_own_api_key`.